The head of customer support at a footwear brand notices that shoppers who chat with an assistant about sizes often have a follow-up question about a past order. She dislikes sending them off to a help center in the middle of a conversation.

The shopping agent in Anthropic's commerce blueprint, an assistant built on Claude that lives in a company's app or website, can handle those questions in the same conversation. Anthropic's examples are where an order is, how to return or exchange an item, and what the refund policy says. The agent answers these instead of sending the customer to a support page.

The blueprint includes an integration point for order history, and the repository has customer care among the agent's skills and tools. A shopper comparing boots could ask how to exchange last week's sandals and then continue shopping.